**Our Claude Tag gateway connection works in most Slack channels but fails in one that has a guest. Is it broken?**

The channel may be the cause. A federated connection (a gateway, AWS role, Google Cloud identity, or authorization server connected through **Federated agent access**) can fail in a channel that includes a Slack guest, is shared with another company through Slack Connect, or is shared across workspaces in your Enterprise Grid. The errors include:

* HTTP 502, `injection failed: this connection isn't available in this channel`
* HTTP 502 with a reason that includes `no identity token was issued`
* HTTP 403, `denied by policy: proxy-supplied org credentials, header values, and re-routing are not available to channel-scoped sessions`
* HTTP 403 beginning `request blocked: no rule`

That last reason also appears when the host isn't allowed.